The agent config and the environment config are the two configurations that a developer supplies to Claude Managed Agents, the hosted service in which Anthropic runs the agent loop. The agent config covers tools, skills, model and system prompt. The environment config covers the sandbox. With both in place the agent can be run, and each of those runs is a session.